**The attach request for our EFS bucket succeeded a minute ago. Can I switch production traffic on?**

Hold off. Under Enterprise Frontier Safeguards (EFS, in beta), attaching a customer-owned bucket to a workspace through the Admin API takes effect with a delay. In the meantime, if the workspace previously had no safety data bucket, its Sealed Safety Data might end up in Anthropic-managed storage.

Send nothing but test requests without sensitive data at first, and watch your bucket under `slab/` or `safeguards-data/slab/`. After the first new object shows up, continue with test requests only for another 10 minutes. The extra wait is needed because Anthropic's servers don't all adopt the change at the same moment.